A freelance translator, Henrik, adds up his expenses at the end of every month on a fresh sheet of paper and redraws a rough category breakdown each time. He wants something he sets up once and returns to.

Recurring work like this suits an interactive artifact in Claude: a standalone output, such as a dashboard or tracker, that opens in its own window next to the chat and can be reused. Claude builds these on every plan, including Free. A specific request works best: "Build a monthly budget tracker where I can input expenses by category, see a pie chart breakdown, and get a warning when I'm over budget." Adding "Create this as an artifact" ensures he gets one.

Where he finds it next month depends on his plan. Paid plans save it in the Artifacts tab, while on Free it stays with the conversation that created it.